**Which key to use while debugging on a laptop**

While prototyping a language flashcard site, a developer wants to call Claude straight from a browser tab on her own computer so that she can inspect requests as she edits. The key closest to hand is the one that her live service uses.

For developing or debugging Claude API calls in a browser on her own machine, she should create a separate Developer API key with two limits. First, she scopes it to a single workspace that contains no production data. Second, she sets a short key expiration at the time she creates the key. These limits matter because a credential in webpage code can be copied and used for everything it allows.

With the Anthropic TypeScript SDK (`@anthropic-ai/sdk`), she also sets the `dangerouslyAllowBrowser` client option to `true`. The shipped flashcard site should call the Claude API from her back end instead.